A reviewer reading an exported session can follow the user's prompts, the assistant's responses, and the tool activity, and that is the full extent of the record. The reviewer will not find thinking blocks, the definitions of the tools, or the configuration of MCP servers, whether the session ran on a user's machine or in the cloud. These limits describe the local and remote session transcripts of Anthropic's Compliance API.